SEP-991, the Model Context Protocol proposal created on 2025-07-07 that added OAuth Client ID Metadata Documents (HTTPS URLs as client IDs), is fully backward compatible. Pre-registered clients continue working unchanged, and so do existing Dynamic Client Registration (DCR) implementations. Servers can adopt the new mechanism incrementally. Clients can detect whether a server supports it and fall back to other registration methods when it does not. A server advertises support in its OAuth metadata:

```
client_id_metadata_document_supported: true
```